Claude Fable 5 was described in Anthropic's July 16, 2026 code migration article as its most capable generally available model. The article says Fable and Claude Opus 4.8 are particularly good at delegating, directing, and verifying parallel workstreams with subagents while finding multiple paths toward stated goals. Jarred Sumner and Mike Krieger both used Fable for key steps in their migrations, particularly in an advisory pattern that used multiple model classes to optimize token consumption.